`cli-probe/` is a directory inside the application-data directory of Claude Desktop on third-party (3P). It holds short-lived AWS credentials files, the same kind that sessions keep in `ccd-session-secrets/<session-id>/`, but for **Test connection** in the in-app configuration window. The app removes these files when the test ends and at each quit. Like the app's other short-lived credential files, they are created with owner-only permissions.